**Claude Models on Google Cloud (Anthropic managed) customer. Since `provider_config` has a `"gcp"` type, is the Admin API how I add our encryption key?**

No. The `"gcp"` type says that the key is held in Google Cloud KMS. The Admin API procedure that uses it, where you create, validate, and attach a customer-managed encryption key (CMEK), is for Claude Platform. Customers on Claude Models on Google Cloud (Anthropic managed) choose the CMEK setup page for their product and follow its steps. That also goes for Claude Enterprise and for Claude Platform on AWS: pick the setup page that matches your product instead of making the three Admin API calls.